**`remote`, `warn`, `fail`, `unknown`, `errored`: the baseline flags**

These five values form the baseline tests of a security inventory on the Claude Enterprise Plugins API. `remote` is a `reach` value, given for example to a version that declares an MCP server or a CLI. `warn`, `fail` and `unknown` are `content_scan.assessment` values. Omit `warn` only if you accept every failed scan allowed in claude.ai, since those can read `warn`. `errored` is a `content_scan.status` and has no `assessment`. When its `reason` is `null`, that state lasts while the compliance configuration that prevented the scan is in place, so the plugin is flagged on each run.